**Retrying an MCP connection after a rejected helper credential**

A rejected credential on a Model Context Protocol (MCP) server in Claude Code is sometimes temporary; a token-rotation race is one such case. Trying again can work, since every connection attempt re-runs the server's `headersHelper` command, the helper that produces the `Authorization` header, and so obtains a new value. If the helper or its credential source needed a fix, make the fix and then start a new attempt by picking the server in `/mcp` and choosing **Reconnect**.